The error messages of the `calculator` tool in the Claude Cookbook "Tool evaluation" notebook (Python, September 10, 2025) consist of the exception text with a prefix:

```python
except Exception as e:
    return f"Error: {str(e)}"
```

In the sample report, with the notebook's model set to `claude-sonnet-4-6`, the agent said these messages helped identify syntax issues but gave no guidance on how to fix them. It recommended error messages that suggest alternatives when a function isn't available.